A group's `display_name` in the Claude Rate Limits API may mention fewer models than the entry governs. Anthropic's example organization response shows this with "Claude Opus 5.5", a label whose entry holds both `claude-opus-5-5` and `claude-opus-5-6` under one set of limits. The label "Claude Opus 4.x" spans five model strings there:

```json
"models": [
  "claude-opus-4-5",
  "claude-opus-4-5-20251101",
  "claude-opus-4-6",
  "claude-opus-4-7",
  "claude-opus-4-8"
]
```

The `models` list, not the label, identifies which model IDs and aliases count against the group.